# Design note: bookkeeping for a long refactoring agent

**Situation.** Our service uses the Claude Agent SDK to run refactors that last many turns and hand subtasks to subagents in parallel. Two things need recording. We want a tally of what each parallel task produced, and we want the complete conversation available for later debugging, even though the SDK compacts long conversations by replacing older messages with a summary.

**Decision.** Both jobs go into hooks, the SDK's callbacks that fire at specific points in the agent loop, such as before a tool runs, after it returns, or when the agent finishes.

**Parallel work.** `SubagentStart` fires when a subagent spawns and `SubagentStop` fires when one completes. Tracking and aggregating parallel task results is a common use of this pair. We note each task on the first event and add its outcome to the tally on the second.

**Transcript.** `PreCompact` fires before context compaction, while the older messages have not yet been summarized. Archiving the full transcript at that moment is its common use, and it is what we do. The hook receives a `trigger` field whose value is `manual` or `auto`, and we store that value with the archive.

**Why hooks suit this.** Context is scarce in a long session. Hook callbacks execute in our own application process, outside the agent's context window, and therefore consume no context. The bookkeeping can run on every subagent event and every compaction without using space that the refactor needs.

**Language.** All three events work in both the Python and the TypeScript SDK.